Some tasks need an agent to search the web or use other tools across several turns and then hand back data in one predictable shape. The Claude Agent SDK covers this with structured outputs. A developer describes the desired shape in a schema, the agent picks and runs any tools it needs to finish the job, and the final result is validated JSON that conforms to that schema. Multi-turn tool use and a fixed output format therefore work together in a single agent run, provided validation succeeds within the SDK's retry limit.